**About to create EFS profiles on a cloud platform**

*We reach Claude through a cloud provider, and I've got time blocked tomorrow to create a single user profile for Enterprise Frontier Safeguards. Anything I should know first?*

Hold off and contact your account team. The path where one user profile covers a whole application for Enterprise Frontier Safeguards (EFS) is for Claude Platform. Customers on a cloud platform should ask their account team before they create any EFS user profiles at all. That instruction also applies to Claude Platform on AWS, which counts as a cloud platform here even though "Claude Platform" is in its name. Use tomorrow's slot to send that question instead of creating the profile.